**Decision guide: choosing values in a downtime record**

These questions arise when the `breakdown-diagnosis` skill of the claude-for-manufacturing plugin emits a downtime record (contract version 3) for `daily-production-report`.

**Is the machine running again?** If it is not, `ended_at` stays null, which signals "still down" and not zero duration. It is one of four stoppage fields with the behavior "Degrades", alongside `duration_minutes`, `reason_code` and `shift`.

**Should the plant's reason code be translated?** It should not. `reason_code` carries the plant's own code and is not remapped to a canonical set.

**Which shift does the stoppage belong to?** The answer for `shift` comes from resolving it against the site's shift pattern and day boundary.

**Which field takes a work order number?** That depends on the kind of order. The production work order that was interrupted goes, normalized, in `production_wo`, with its original wording in `production_wo_verbatim`. When the first is null, the second is null too. A maintenance ticket belongs in `maintenance_wo`, a field that is never named `work_order`. All three are optional.

**What goes in `safety_reason`?** The field is required when the boolean `safety_flagged` is set. It names the applicable trigger from the "What counts as a safety implication" part of the `breakdown-diagnosis` SKILL.md, together with its evidence. When the flag is false, the text is "none of the safety triggers shown".

**How settled is the cause?** The required `diagnosis_state` enum offers `advisory`, `technician_confirmed` and `superseded`, so that advice stays labelled as advice. Chain 4, breakdown to next report, pauses at a human working a physical machine, and the diagnosis is advisory throughout. Presenting an unconfirmed leading cause as the reason for a stoppage asserts something that no one verified.